The sentinel technique tells a Claude API bash tool session where one command's output stops. A pipe to a bash process that is still running never reports end-of-file, so another marker is required. Anthropic's Python example builds a string unique to each call, echoes it after the command, and reads until it appears:

```python
sentinel = f"__CLAUDE_BASH_DONE_{uuid.uuid4().hex}__"
self.process.stdin.write(f"{command}\necho {sentinel}\n")
self.process.stdin.flush()

output = []
for line in self.process.stdout:
    if sentinel in line:
        break
    output.append(line)
return "".join(output)
```

`self.process` is the long-lived shell, and the lines gathered before the marker form the command's output.